**MCP tunnels Security guide: scope**

"Security" is the title of Anthropic's guide for people who operate MCP tunnels on Claude Platform, a research preview feature available by access request. Its three subjects are hardening guidance, credential rotation, and breach response. It is a follow-up to installing the tunnel stack, for example on a Kubernetes cluster with the Anthropic Helm chart. Diagnosing connectivity, TLS, or routing problems is the job of a separate guide, Troubleshooting.